Setting `TF_LOG_PROVIDER` to `DEBUG` makes the Anthropic Terraform provider log every request and response. The command below applies with logging on and saves the log to `provider.log`:

```bash
TF_LOG_PROVIDER=DEBUG terraform apply 2> provider.log
```

Within the logged API requests and responses, the provider's own credentials and all fields that the schema marks as sensitive are redacted. Secrets can still surface in other places, so review the file before you share it.